Reusing the click handler for attachments looked sensible to the developer of a science-fair entry assistant: accept either a screen position or an element, then act. For uploads, that handler is too permissive.

When the optional `file_upload` member of the Claude API's browser use tool is enabled, Claude's call comes as a `tool_use` block like this:

```json
{
  "type": "tool_use",
  "id": "toolu_01N7gVzFEfZjLjgsYwnrPgrF",
  "name": "file_upload",
  "toolset_name": "browser",
  "input": {
    "target": { "type": "ref", "ref": "ref_12" },
    "paths": ["/home/user/uploads/summary.pdf"],
    "tab_id": "tab-2"
  }
}
```

`left_click` accepts a coordinate or a reference, but the `target` here is a reference only, such as the tags that `read_page` and `find` attach to elements. Setting files on an input requires knowing exactly which element it is. The handler looks up `ref_12` in `tab-2`, checks the resolved path against its allowlisted upload directory, and sets the file.